**What does Anthropic's Ruby SDK v2 change for typed codebases around `type` fields? One service runs Sorbet and another uses RBS.**

Both are affected wherever a required `type` has only one value, which mostly means beta Managed Agents classes (Claude API version 2026-10-21). Under Sorbet the field is a plain `Symbol`, and the `Type::OrSymbol` and `Type::TaggedSymbol` aliases were removed along with their modules. `OrSymbol` also permitted a `String`, so `.new(type: "text")` stops type-checking. Pass `:text` or omit the keyword:

```ruby
Anthropic::Beta::Sessions::BetaManagedAgentsTextBlock.new(type: :text, text: "Hello Claude!")
Anthropic::Beta::Sessions::BetaManagedAgentsTextBlock.new(text: "Hello Claude!")
```

Under RBS, each class's `type_` alias is gone, and the field's type is the literal itself, such as `:text`.